Creative freedom is protected by an explicit instruction when Claude drafts a design philosophy, the written aesthetic movement behind a piece of visual art. The user's input or instructions "should be taken into account, but used as a foundation; it should not constrain creative freedom." This guidance appears in canvas-design, Anthropic's skill for .png and .pdf art in the anthropics/skills GitHub repository.